A communications lead at a small architecture practice was asked to brief her colleagues on how an assistant they had tried earlier in the year had changed. She wanted one dated summary from the maker to point to.

Anthropic's article "What's new in Claude: Turning Claude into your thinking partner," published November 20, 2025, serves that purpose. It covers the Claude apps and says that Anthropic had shipped many features over the past few months, naming memory, voice and file creation among them. Anthropic's claim was that these features add up to "something bigger: Claude as a thinking partner." For her briefing, she can cite the title and the date, list those three features, and attribute the thinking-partner description to Anthropic.